**Symlinks in a Claude Code marketplace plugin**

Symbolic links created inside a plugin's directory let the plugin share files with other parts of its marketplace. Claude Code decides what to do with each link when it copies the plugin into its cache, based on where the target resolves:

- Inside the plugin's own directory: preserved as a relative symlink.
- Elsewhere in the same marketplace: dereferenced, so the target's content is copied in place of the link.
- Outside the marketplace: skipped for security.

Plugins installed from a local path, or from a `command` source in its default `copy` mode, keep only the first kind.